**Q: My change to anthropic-sdk-typescript leaves every type signature alone and CI passes, but it alters what happens at runtime. I suspect it could still count as breaking. Am I right?**

Yes. The repository's CLAUDE.md, the file of context for human and AI contributors, says "Runtime behavior is the contract." A runtime change that users could depend on is breaking even when no signature changes and no check sees it. Two related rules apply to new work. With a new feature switched off, nothing changes: the requests, the responses and the errors are the same as before the feature existed. And new implicit behavior, meaning something the SDK starts doing without being asked, ships with a way to turn it off.